**Back on your server with nothing left to complete**

A user picks **Continue with Claude** in Claude's beta connector sign-up dialog box, leaves your server, and comes back, but your server no longer has the request that Claude sent. Does your login code start a fresh session? Then move the request into that fresh session. Also inspect the session cookie: if its attribute is `SameSite=Strict`, the value to use instead is `SameSite=Lax`.